**`synced[0]` rows with `commands path not found`**

A tag such as `synced[0]` labels the row for a Claude Code plugin synced from claude.ai. Before v2.1.299, `commands path not found` could appear on such a row at startup. It appeared when another Claude Code session on the same machine had updated the plugin moments before and moved its files. Restart Claude Code to load the plugin, and update to v2.1.299 or later to keep the message from appearing for this reason.